# Troubleshooting: Delete Session on Google Cloud (Anthropic managed)

**Situation.** You are using curl to delete a Managed Agents session on Google Cloud (Anthropic managed) through the beta Delete Session endpoint, and you have not received the deletion confirmation. Compare your command with Anthropic's example for this platform:

```bash
curl https://claude.googleapis.com/v1/projects/$ANTHROPIC_GOOGLE_CLOUD_PROJECT/locations/global/workspaces/$ANTHROPIC_GOOGLE_CLOUD_WORKSPACE_ID/invoke/v1/sessions/$SESSION_ID \
    -X DELETE \
    -H 'anthropic-version: 2026-10-21' \
    -H 'anthropic-beta: managed-agents-2026-04-01' \
    -H "Authorization: Bearer $(gcloud auth application-default print-access-token)"
```

**Check the URL.** The host is `claude.googleapis.com`. The Google Cloud project and the workspace ID both sit in the path, with `locations/global` between them. After the workspace comes `/invoke`, and then the endpoint's own route, `/v1/sessions/{session_id}`. An unset `ANTHROPIC_GOOGLE_CLOUD_PROJECT`, `ANTHROPIC_GOOGLE_CLOUD_WORKSPACE_ID` or `SESSION_ID` variable leaves an empty segment in the URL.

**Check the token.** The bearer value in this example is the output of `gcloud auth application-default print-access-token`. A command copied from the `api.anthropic.com` example carries `$ANTHROPIC_API_KEY` in that position, so replace it. Keep double quotes around the header so that the shell runs the `$(...)` substitution.

**Check the method and headers.** The method is DELETE, set with `-X DELETE`. Anthropic's example requests for this endpoint, on Google Cloud as well as on the Claude API and Claude Platform on AWS, send `anthropic-beta: managed-agents-2026-04-01` and `anthropic-version: 2026-10-21`.

**Before you retry.** `DELETE /v1/sessions/{session_id}` removes the session permanently. Verify that `SESSION_ID` points at the intended session before running the corrected command.